**Q: What workflow does plugin-dev suggest for an agent that reviews code or docs?**

That job falls under the analysis agent template (Pattern 1) in system-prompt-design.md, a reference in Anthropic's plugin-dev toolkit for Claude Code plugins. The template casts the agent as "an expert [domain] analyzer specializing in [specific analysis type]" and gives it a six-step process:

1. **Gather Context**: the agent reads the material using available tools.
2. **Initial Scan**: it identifies obvious issues or patterns.
3. **Deep Analysis**: it examines specific aspects against criteria.
4. **Synthesize Findings**: it groups related issues.
5. **Prioritize**: it ranks them by severity, impact or urgency.
6. **Generate Report**: it formats the results according to the output template.